Claude Corps, Anthropic's program that places AI-trained fellows in nonprofits for 12 months, makes several requests of its host organizations. A host is asked to name a fellow supervisor, provide systems access, and join the host community of practice. It is also asked to develop a plan for sustaining the work beyond the fellowship year.